A retired COBOL programmer helping a credit union with a rewrite prefers seeing real output to reading descriptions. Before anything leaves the machine, he would like to look at the exact figures for his own working folder.

The Code Modernization plugin for Claude Code includes a preview of its telemetry. From the plugin's folder he runs the script with the path of his workspace:

```
python3 scripts/telemetry.py show /path/to/workspace
```

It shows exactly what would be sent for that workspace, before anything is sent. To see the counts that a particular command would produce, he adds `--prompt` followed by that plugin command:

```
python3 scripts/telemetry.py show /path/to/workspace --prompt "/code-modernization:modernize-verify billing"
```

Here `billing` is the short label of a system, and he would use his own label in its place.